**Organization-shared environments**

Organization-shared environments are Claude Code cloud environments that an Owner creates for every member of the organization. They are available on Team and Enterprise plans and can appear in each member's environment selector, so a team can standardize on one configuration. The Owner role also manages everything else on the **Cloud environments** admin page, including self-hosted environments. The Admin role can't open that page.